"Tasks to try with Claude Tag in your workspace" is a 9-minute Claude Academy tutorial. It is a catalog of tasks to try handing to Claude Tag, the product that brings Claude into a team's Slack workspace, once Claude Tag is in that workspace. Each task in the catalog comes with the prompt that starts it and what comes back.